**Q: `/v1/user_profiles` via the Anthropic-managed Google Cloud offering. Workspace ID needed?**

No. Claude Models on Google Cloud (Anthropic managed) has two kinds of route that work without a workspace ID. User profile routes, at `/v1/user_profiles`, are one. Organization-level routes, meaning any path that starts with `/v1/organizations/`, are the other.

Outside those two groups the normal rule applies. The workspace ID is a value starting with `wrkspc_`, set in `ANTHROPIC_GOOGLE_CLOUD_WORKSPACE_ID`, and it is required unless you set a base URL through `ANTHROPIC_GOOGLE_CLOUD_BASE_URL`. With neither of those, the SDK client (in beta) raises an error, so an app that also calls `client.messages.create(...)` still needs one of them.